Getting Claude past generic advice about Azure is the stated purpose of one plugin in the claude.com marketplace. According to its listing, the plugin turns Claude into an Azure expert, and it does so by bringing together specialized Azure skills and the Azure MCP server in a single integration. The plugin that pairs that server with those skills is listed under the name Azure.